**Q: I'm new to the Legal Builder Hub and a bit wary. Once I install a community skill, it starts auto-updating straight away, doesn't it?**

No. According to the notes in the README of the Legal Builder Hub plugin, in Anthropic's claude-for-legal repository, auto-update is off by default. The notes say that you can turn it on per skill if you trust where that skill comes from. The README's security description adds limits on how updates work: the auto-updater pins to commit SHAs rather than mutable tags, shows the full diff including hooks and MCP changes, and requires explicit approval per update. It also states, "There is no auto-apply mode." To check installed skills for updates yourself, run `/legal-builder-hub:auto-updater`.